**Traffic that bypasses the sandbox**

Some of an agent's network activity never passes through its sandbox. Claude Managed Agents makes the connections to MCP servers itself, web search and web fetch execute on Anthropic's side, and self-hosted environments offer no MCP server allowlist. A signed network ceiling on an NVIDIA OpenShell sandbox cannot govern any of it. The openshell-policy reference in claude-quickstarts answers by refusing such sessions unless their profile accepts them with `outside_routes`. Because it looks only as each work item arrives, a change made to a session afterwards is noticed one work item later. The step doing this is `admit`.